**Q: I'm new to fund operations and have a whole stack of LP capital-account statements ready to send. Which part of the Statement Auditor plugin reviews them all, and when should I run it?**

Use `statement-auditor`, the component that shares its name with the Statement Auditor plugin in the Claude marketplace. It audits a batch of pre-generated LP capital-account statements against the fund NAV pack before distribution. The audit ties out three things, meaning it checks that they agree with the NAV pack: balances, allocations and fees. Discrepancies are flagged. As for timing, the listing says to use it as the final check, so it belongs after the statements have been generated and before they are distributed.